The developer of a school-announcements service tracks every deadline as a `long` of epoch milliseconds and plans to hand a Slack token's expiry to the Claude SDK in the same form.

The Java SDK for Claude Managed Agents (beta) represents this value differently. On an MCP OAuth credential stored in a vault (the store for MCP server logins), `expiresAt` is a `java.time.OffsetDateTime`, a date and time with a UTC offset. The service should convert its value to that type before building the credential:

```java
import java.time.OffsetDateTime;

var auth = BetaManagedAgentsMcpOAuthCreateParams.builder()
    .mcpServerUrl("https://mcp.slack.com/mcp")
    .accessToken("xoxp-...")
    .expiresAt(OffsetDateTime.parse("2026-04-15T00:00:00Z"))
    .refresh(refreshSettings)
    .build();
```

The trailing `Z` marks the time as UTC. The same type is used when the credential is rotated: `BetaManagedAgentsMcpOAuthUpdateParams` receives the new expiry as, for example, `OffsetDateTime.parse("2026-05-15T00:00:00Z")`.